Workato, a plugin in the Claude marketplace, accepts natural language commands as the way to build and deploy business process automations, according to its listing. The listing describes these automations as "sophisticated" and gives "streamlined operations" as their purpose. Both stages are named in the claim: building an automation and deploying it.